Each night a car dealership's customer database changes: new buyers appear, dozens of records get edits, and now and then one person must come off the call list. The developer syncing those changes into Zoom works with the contacts inside a campaign contact list. According to the Zoom Contact Center API reference in the Zoom plugin for Claude, the path is `/contact_center/outbound_campaign/contact_lists/{contactListId}/contacts`. GET lists the contacts (`listCampaignContactListContacts`), POST creates a contact (`createCampaignContactListContact`), and PATCH updates a batch of contacts (`Updateabatchofcontactsonacampaigncontactlist`), which suits the nightly edits. For a single person, the sync appends `/{contactId}`: GET retrieves that contact, PATCH updates it, and DELETE removes it from the list.